`additionalRedirectReferrerHosts` is a string attribute of `inferenceVertexWorkforceOidc`, the identity provider object for Vertex Workforce Identity in Claude Desktop on 3P. It lists space-separated hostnames that the app accepts as the referrer of the sign-in callback, in addition to the authorization URL's host. When a callback is rejected because of its referrer, the app log names the rejected host, and that hostname is the one to add.